**After `model_request_failed_error` on the main thread, I still see tool calls coming in. Shouldn't everything have been torn down?**

What you're seeing is expected. For the primary thread of a Claude Managed Agents (beta) session with async tools, the Managed Agents errors page lists two causes of `model_request_failed_error`. Each is an `exhausted` error from a model request: a `session.error` event whose `retry_status` has the type `exhausted`. That makes each one a stop rather than an error that ends the scripts.

At this kind of stop, new calls from scripts can run, and your next message leaves the scripts open. The thread stays `running` while they work, so runtime accrues. Interrupt the agent if you want them ended.